**Briefing for administrators: Require trusted devices and project tags**

Before turning on **Require trusted devices** in claude.ai, an administrator who automates project tags should know how the setting interacts with the project tag endpoints, which are in beta under the header `ce-project-tags-2026-10-09`.

**Where the setting is.** Open **Organization settings**, go to the **Capabilities** page, and look under **Remote sessions**.

**What protection means.** A protected project is a project in the new projects experience that people can use only on a device they registered as trusted. While the setting is on, a private project that someone creates on a trusted device can begin in this protected state.

**Effect on automation.** An Admin API key has no link to any device. A request for a protected project's tags therefore gets a `404`, identical to the error for a deleted project. The tags themselves are not lost; the project keeps them.

**Turning the setting off does not undo it.** A project that started out protected remains protected after the organization disables **Require trusted devices**.

**There is no API listing of protected projects.** List projects in the Compliance API returns every project's ID in `id`, including unused projects and deleted classic projects, but neither it nor any other API reveals which projects are protected. That endpoint needs the Compliance API turned on and the `read:compliance_user_data` scope, which should stay off the key that sets tags, since it can read every chat, file, and project in the organization.

**Recommendation.** Have tagging jobs record a `404` as "deleted or protected" rather than concluding that the project and its tags are gone.